# Worked example: listing Slack channels with the Python SDK and the Claude Tag API

An administrator at a Claude Enterprise organization wants to print the channels of one Slack workspace. The Claude Tag API (beta, Claude Enterprise only) offers a channel list, and the Anthropic Python SDK wraps it in an auto-paginating iterator, which fetches later pages as the loop consumes earlier ones.

```python
client = anthropic.Anthropic()

channels = client.beta.organization.claude_tag.slack_channels.list(
    slack_workspace_id="T01ABCD2EFG"
)

# Automatically fetches more pages as needed.
for channel in channels:
    print(f"{channel.id}: {channel.slack.channel_id}")
```

`T01ABCD2EFG` is Slack's own workspace ID, the form that the query parameter expects. Each printed line pairs the API's channel ID with Slack's ID for that channel.

The call sets no `limit`, so pages hold up to 20 channels, yet the loop doesn't end at 20: the limit sizes a page and puts no cap on the total. Any value from 1 to 100 is valid, and anything else gets `400`. Output starts with the most recently created channel, because lists are sorted by `created_at`, newest first, with no alternative order.

Each page is a `GET`, so it draws on the organization's read budget: a burst of 120 requests, refilled at 2 per second. `POST` and `DELETE` requests use a separate budget with a burst of 60 and a refill of 1 per second. All of the organization's keys share both.

For a single known channel, add `slack_channel_id` with Slack's channel ID to the same request. It becomes a lookup that doesn't page, disregards a cursor or a valid limit, and returns no cursor.